**Q: How do I know whether `helm uninstall` is allowed when fixing setup for an MCP tunnel in Claude Enterprise? I'm new to Helm and nervous about deleting things.**

Look at the release history:

```bash
helm history mcp-tunnel -n mcp-tunnel
```

Only a failed revision 1 means that the first install failed. That is the one case for uninstalling:

```bash
helm uninstall mcp-tunnel -n mcp-tunnel
```

The command keeps the `mcp-tunnel` Secret, which you shouldn't delete because it can hold a certificate authority (CA) already on the tunnel. Install the chart again afterward.

Otherwise the release stays installed. After a failed upgrade, run the same `helm upgrade` again, and in any other case apply the change. Substitute your install name if it differs. Research preview tunnels need release 3.0.0 or later.